A new client has just arrived with accounts but no written policy and no assigned model. The advisor, Simone, still wants something to measure the allocation against.

When no target is on file, the portfolio-rebalance-review skill in Anthropic's Claude for Financial Advisors plugin tells Claude to offer BlackRock Advisor Center's lineup, if it is connected, rather than improvise. Claude shows candidate families and risk profiles and lets Simone pick; it never selects a model or risk profile for her. If she declines, or the platform isn't connected, Claude asks for target bands.

A model chosen this way is not a client IPS (investment policy statement), so the drift table and every figure derived from it are labeled:

"vs. advisor-selected illustrative model [name] — not a client IPS"

That label carries into the memo and the Executive Summary.